**I sent the wrong PKCE verifier to Claude's OAuth token endpoint and got `invalid_grant`. Surely I can resend the same code with the right one?**

You can't. In Claude Platform OAuth (beta), a code that doesn't match the `redirect_uri` or `code_verifier` is used up by the mismatch, so a corrected second attempt with it fails too.

At the code exchange, `invalid_grant` has these causes:

- The code expired (it lasts 5 minutes) or was already used.
- The person who approved has signed out.
- The code doesn't match the `redirect_uri` or `code_verifier`.
- The customer approved again with the same scopes while their connection has a refresh token.

A refresh request can also return `invalid_grant`, so record which grant type failed when you log the error.